Removing an org-wide installation of the Claude app on Slack Enterprise Grid does not, on its own, delete Claude data. This holds whether the installation is removed from the whole grid or from just one of its workspaces. To delete the data, ask an Owner of the Claude organization to disconnect the Grid in the organization's Claude Tag settings.